**Writing a unit test for our extended thinking config on the Claude API. Should the assertion be `>=` or `>`?**

Use the strict form. In extended thinking, `budget_tokens` (the thinking budget) must stay below `max_tokens`; the Claude API returns a 400 when `budget_tokens` >= `max_tokens`, and equality counts as a failure.

```python
assert max_tokens > budget_tokens
```

A pair such as `max_tokens` 6000 with `budget_tokens` 3000 passes this check, while 6000 with 6000 does not.

The test matters only for models that still take a budget. On Claude Opus 5.6, Claude Sonnet 5.6, Claude Opus 5.5, Claude Opus 5, Fable 5/5.1/5.2, Opus 4.8 and Opus 4.7, `thinking: {type: "enabled", budget_tokens: N}` is removed and returns 400; use `thinking: {type: "adaptive"}` there.